**Why individual latency gains can't be summed on the Claude API**

Two changes that each shorten the wait on a Claude API workload won't necessarily deliver the sum of their gains when both are applied. Effects don't simply add, so the combined result has to be measured directly. The working order is to compare every candidate on its own with the current setup, keep those that helped, and then time that set together.